**Q: What setup do I need before Claude Code can subscribe to MCP events? I usually run in `bypassPermissions` mode.**

That mode is a blocker: Claude can't subscribe in some permission modes, such as `bypassPermissions` and `dontAsk`. MCP events, which let Claude start working when a connected server reports something like a finished build, are in public beta and need Claude Code v2.1.345 or later, plus:

- **Account**: a claude.ai sign-in on a Pro, Max, or Ultra plan
- **Session**: local, interactive terminal, with Code Mode off
- **Connection**: no LLM gateway, and feature-flag fetching turned on
- **Model**: one that supports auto mode
- **Server**: HTTP or stdio, on MCP protocol revision 2026-07-28

Subscribe only to servers you trust, since events can carry prompt injection.